**The four `response.usage` fields used to inspect prompt caching**

`response.usage` on a Claude Messages API response carries token counts. The Claude Cookbook guide "Enhancing RAG with Contextual Retrieval" (September 13, 2024) prints four of its fields in Python to check prompt caching performance: `input_tokens`, `output_tokens`, `cache_creation_input_tokens` (input tokens written to cache) and `cache_read_input_tokens` (input tokens read from cache). The guide's single-chunk sample run showed 3412, 76, 0 and 0 for these fields.

```python
print(f"Input tokens: {response.usage.input_tokens}")
print(f"Output tokens: {response.usage.output_tokens}")
print(f"Cache creation input tokens: {response.usage.cache_creation_input_tokens}")
print(f"Cache read input tokens: {response.usage.cache_read_input_tokens}")
```